# A conversation about prototyping with the browser use tool

Two engineers were planning an agent that fills in web forms with Claude's browser use tool, the `browser_toolset_20260801` toolset that lets Claude act in a browser run by the application.

**Mara:** We deploy on Google Cloud. Does it matter whether we take the Anthropic managed or the Google managed Claude Models offering?

**Ilya:** Not for model choice with this tool. Both have the same list as the Claude API and Microsoft Foundry (hosted on Anthropic), all through the Messages API.

**Mara:** Which models are on it?

**Ilya:** By family: Claude Fable 5.2, 5.1 and 5; Mythos 5.2, 5.1 and 5; Opus 5.6, 5.5, 5 and 4.8; Sonnet 5.6, 5.5 and 5; and Haiku 5.5. Foundry hosted on Azure has its own, shorter list, so don't carry this one over to it.

**Mara:** Do we have to write the loop that passes tool calls to the browser and results back?

**Ilya:** Not if we use the browser toolset class in the Python or TypeScript SDK, which is in beta. The SDK runs the loop and the checks we configure. We supply a driver, the code that controls the browser, and we can start from a partner's driver or write one ourselves.

**Mara:** I also want token numbers for two candidates, Claude Sonnet 5.6 and Claude Haiku 5.5, before we commit.

**Ilya:** The token counting endpoint can estimate a request in advance. Include the toolset entry, which has a type and no `name`:

```json
{ "type": "browser_toolset_20260801" }
```

After a real run, we read `usage` in the response, which reports the exact count for that request.